A chief of staff has taught Claude several of his team's routines, and now a big review is due. Does he have to list every routine and say which runs first? In Claude Cowork those routines are skills. A skill teaches Claude a procedure a team uses, such as how it builds a report, formats a deck or runs an analysis.

Anthropic's July 16, 2026 article on Claude Fable 5 says he doesn't need to say which skills to use or in what order. It calls this delegating the procedure, one way of handing Claude a decision the user would normally make. He can simply write "put together the quarterly review the way we always do it," and, according to Anthropic, Claude Fable 5 picks the right skills at the right moment.